**Folders whose names look like wildcards**

Directory names such as `[WIP] project` or `notes (draft?)` hold characters that normally have meaning in a glob, namely `*`, `?`, `[` and `]`. So that rules can still reach such folders, an entry with those characters counts as a pattern and, when the part containing them exists on disk, as the spelled path too. If `/work/[WIP] project` exists, `/work/[WIP] project/keep` is both pattern and path, and `/work/[WIP] project/**/.env` also means `**/.env` under that folder. Denies cover every reading and allows permit every reading. This is how Anthropic Sandbox Runtime (srt) treats its filesystem entries.

```json
"denyWrite": ["/work/[WIP] project/keep"]
```